**Since compaction returns no actual reply, I figured it wouldn't touch my rate limits. Right?**

No. With on-demand compaction, a beta feature of the Claude Messages API (header `compact-2026-09-04`), the request with the `compaction` parameter runs a summarization call, and that call is billed and rate-limited the same way as any other request. Plan capacity for it, particularly if many conversations compact around the same time. Its usage shows up as the `compaction` entry in `usage.iterations`.

The compaction cost belongs to that call alone. When you place the returned `compaction` block at the front of `messages` on later requests, no further compaction cost is added, however many turns carry it.